Tunnel OAuth configuration values on a Claude Enterprise MCP tunnel connector are fixed once the Owner adds the connector. Correcting one means removing the connector and adding it again. Turning the setting on for an MCP server that already has a connector also starts with removing that connector, in **Organization settings > Connectors** in claude.ai. Any removal means that each member has to connect again, so check the values before handing them to the Owner.